A site reliability engineer at a ticketing company keeps learning about broken buttons from angry customers, days late. Her alerts fire on code errors, but these breakages produce none. She wants something watching for people getting stuck even when the logs stay clean.

Fullstory's listing for its Claude connector suggests a scheduled task called "silent-failure watch" for this. Claude checks key flows hourly for frustration that has no logged error and flags anything new. Fullstory autocaptures frustration signals such as rage clicks and dead clicks, which gives Claude something to look at beyond exceptions. The engineer adds Fullstory to Claude and sets the watch up as a standing job on the flows that matter to her, such as seat purchase. Each answer links to Fullstory, where she can verify a flag.